**Live replies and a backlog: which Claude endpoint for each?**

*Our support tool has two workloads. People chat with Claude in a sidebar, and separately we want summaries of years of archived tickets, no rush. Same endpoint?*

Split them. The sidebar is a conversational interaction, which is what the Messages API at `POST /v1/messages` is for. The archive is a large volume of Messages requests that nobody is waiting on, so send it through the Message Batches API at `POST /v1/messages/batches`. That API processes the requests asynchronously and reduces the cost by 50 percent. The asynchronous processing is the condition to weigh: it fits your ticket backlog, while the person typing in the sidebar is served by the Messages API.